**Schema walkthrough: a verdict table for an Inference hooks server**

With Inference hooks, available only to Claude Enterprise organizations, Anthropic sends a signed HTTPS `POST` to an AI security server that you run, and the server answers with an allow or deny verdict. If the server keeps a history of its decisions, two columns in that table deserve attention. Here is one possible layout in SQL:

```sql
CREATE TABLE verdicts (
  webhook_id   TEXT PRIMARY KEY,
  reference_id TEXT,
  verdict      TEXT NOT NULL
);
```

**The primary key.** Fill `webhook_id` from the `webhook-id` request header. The body's `request_id` field carries the identical value, so a second column for it adds nothing. Each delivery gets its own value, with one useful property: when a connection attempt fails, Anthropic retries once after 100ms and sends the same `webhook-id` again. That makes the header an idempotency key, and a uniqueness constraint on it gives you deduplication. After your server has responded, the exchange is not retried.

**The join column.** `reference_id` travels in the opposite direction: your server returns it with the verdict. Anthropic copies it onto the `inference_hooks_request_denied` compliance activity that it records for the denial, and that activity is visible in the Activity Feed. Reading the value from a feed entry and looking it up in this column leads to the row that your server wrote.

The columns have separate jobs. `webhook_id` decides whether a row already exists for a delivery, and `reference_id` connects a row to a denial in the Activity Feed.